A nightly job triages bug reports with Claude Managed Agents (beta), Anthropic's hosted surface for stateful agents. The developer's draft script builds a brand-new agent on each run, and his alternative idea is to pass the model and system prompt when starting each session.

Neither design follows the platform's mandatory flow: **Agent (once) → Session (every run)**. The agent is the persistent config. It holds `model`, `system`, and `tools`, and those three settings never go on a session.

The triage job should be split in two. A setup step creates the agent a single time, with its model, triage instructions, and tools, and keeps the agent's ID. Each night, the job starts a new session and references the existing agent by that ID.

Running `/claude-api managed-agents-onboard` in Claude Code covers this flow and generates runnable code, including the session loop.